A practice drill on one case can reveal that a law student's weakness extends to the subject as a whole, and the next step then is `/law-student:socratic-drill [subject]`. It can also involve a rule the student ought to memorize, in which case Claude offers to put that rule in the flashcard deck. Both follow-ups are instructions in `cold-call-prep`, a skill of the Law Student plugin in Anthropic's claude-for-legal repository.